One rule in the deploy-rollout triage reference of Anthropic's On-Call Kit reads: "Enforcement layers fail closed, enrichment layers fail open". It adds that fail-closed layers produce the most misleading errors in the chain, so the responder should name which dependency degraded. An example row in the same file describes deploys stopping fleet-wide after a policy or admission change, where an enforcement layer rejects what it used to accept.